An investor reviewing a portfolio with Claude may want to know which stocks are lagging this year, which ones beat or missed last quarter's earnings expectations, and how each is valued against its own history. One prompt covers all three: rank holdings by year-to-date performance and flag laggards, sort out the earnings beats and misses, and compare every stock's forward P/E with its 5-year average. In Claude Academy's portfolio performance review workflow, these requests are the position-level portion of the Analyze phase.